# Decision guide: how much to specify when Claude investigates a question

Use these questions to decide what goes into the prompt of a Claude agent that gathers information.

**Is it any kind of research task?** Include two things. State clear success criteria, so that Claude knows what a successful answer to the question looks like. Ask Claude to verify what it finds across multiple sources. Claude's latest models find and synthesize material from multiple sources effectively, and these two additions help them produce their best results.

**Is the task complex, or the corpus large?** Ask for a structured method as well. Four elements make it up:

- several competing hypotheses, developed while data comes in;
- confidence levels recorded in progress notes, which improves calibration;
- regular self-critique of both the approach and the plan;
- a hypothesis tree or research notes file that Claude keeps updated, which persists information and makes the work transparent.

With this structure Claude can work through a large corpus methodically and revisit its findings in rounds.

**Does the agent have subagent tools, and which model runs it?** Subagents are specialized agents that Claude can delegate to. On Claude Opus 4.6, expect a strong pull toward using them, sometimes where direct work is enough; an investigation of source code might spawn subagents when a single grep call would be quicker and sufficient. Claude Opus 5 likewise delegates more readily than prior models. Watch the runs for overuse.

**Are you seeing excessive delegation?** Add explicit guidance. Reserve subagents for parallel work, isolated context, or independent workstreams with no shared state. Direct Claude to handle simple tasks, sequential operations, single-file edits, and context-dependent steps itself.